**When a Standard Schema library has no `~standard.jsonSchema`**

A validation library, or one version of it, may implement Standard Schema without the Standard JSON Schema interface, `~standard.jsonSchema`. That interface is where the Anthropic TypeScript SDK normally gets the JSON schema it sends to the API for Claude's structured outputs (beta). The fix is to pass the `jsonSchema` option, typed `Record<string, unknown>`, to `betaStandardSchemaOutputFormat(schema, options?)`, and that value is sent instead of a derived one. Checking the reply is a separate job: the helper validates and parses it through the schema's `~standard.validate`, which is synchronous.

```ts
output_config: {
  format: betaStandardSchemaOutputFormat(schema, { jsonSchema: myJsonSchema }),
},
```